A three-month pilot has ended, and Daniel, who maintains the company's cleanup jobs in Go, must remove the special Claude Code configuration that was written for the pilot team's access group.

In the Anthropic Go SDK, the beta method `RBACGroups.Delete` fits. It belongs to the service for Claude Code managed settings per RBAC (role-based access control) group, and its arguments are a context, the group ID string and a params struct:

```go
deleted, err := client.Beta.Organization.ClaudeCode.ManagedSettings.RBACGroups.Delete(
	ctx, rbacGroupID,
	anthropic.BetaOrganizationClaudeCodeManagedSettingRBACGroupDeleteParams{},
)
```

The request is DELETE /v1/organizations/claude_code/managed_settings/rbac_groups/{rbac_group_id}. The result has its own type, `*anthropic.BetaDeletedClaudeCodeRBACGroupManagedSettings`, which differs from the `*anthropic.BetaClaudeCodeRBACGroupManagedSettings` that `Get` and `Set` return. Daniel therefore declares a separate variable for it in his job.